**Q: No simulation results yet, only the matrix. Can trade-study-report still do anything?**

Yes. When only the trade study matrix exists (the criteria, weights, options and scores) and there are no analysis results yet, the trade-study-report skill in the Claude for Manufacturing plugin still produces the scored comparison. It clearly marks that comparison as judgment-based, not analysis-based. The label runs throughout, so every score reads as judgment and none is presented as coming from analysis. The skill will not supply the missing results itself, because it reads scores that already exist and does not run analysis.